Apps doing only user-level messaging through Zoom's Team Chat API can leave one configuration step out, while Chatbot API apps need it. It sets the URLs the Zoom client should accept (Domain Allow List) and the app's home page (Home URL), each shown with the example `https://yourdomain.com`. It also requires checking Team Chat under "Select where to use your app" at Features → Surface. The Zoom plugin's setup guide, in Anthropic's knowledge-work-plugins repository, calls this step Enable Team Chat.